**Claude introduced itself and suggested tasks when I invited it to one Slack channel, but in another channel it joined silently. Is the second one broken?**

Probably not. Claude Tag, which is Claude working in Slack, posts a short intro on its own when a person first invites Claude to a channel. For that intro, Claude reads the channel's history and proposes a few tasks it could pick up. Three situations skip it: a bot added Claude, the channel is org-shared, or the channel already has memory. If your quiet channel fits one of those, the silence is expected. To confirm that Claude is running there, send `@Claude what can you access from this channel?` and look for a reply.